**How do I turn on a Skill for a single Claude API call?**

Put it in the `container` parameter of your Messages API request. Agent Skills are packages of specialized expertise that extend Claude for tasks such as creating documents, and `container` holds a `skills` list that specifies which ones Claude can use. In the Python SDK, enabling Anthropic's PowerPoint Skill looks like this:

```python
container={"skills": [{"type": "anthropic", "skill_id": "pptx", "version": "latest"}]}
```

Pass that argument to `client.messages.create` next to `model`, `max_tokens` and `messages`. The request also needs the code execution tool in `tools`, because Skills require it, and a model that supports that tool.